Repeating a reminder throughout a Claude API tool loop keeps the prompt cache intact as long as the history only grows. Two forms achieve that, and neither removes old copies. With no beta, the user message holding the `tool_result` blocks ends with a reminder `text` block. Under `mid-conversation-system-clear-at-2026-08-21`, where mid-conversation system messages are available, a fresh `role: "system"` message with `clear_at: "next_user_message"` follows every `tool_result` message. Avoid per-result repetition on Claude Sonnet 5.5, which can ignore both. The non-beta block looks like this:

```json
{"type": "text", "text": "Reminder: stay on the assigned task."}
```